Arguments over whether a prompt passage matters can be ended with two eval runs on the Claude app: the cleaned opening prompt without the passage, and the same opener with it. Matching results suggest that the passage contributes nothing the eval can see. A forced-reasoning ritual went through this comparison and came out under 2% apart on cost, with identical outcomes on the held quality gate, so it counted as dead weight within the test's sensitivity. The comparison is known as a two-cell ablation.